**Overriding configuration for one browser tool**

Config overrides for the Claude Messages API's browser toolset are defined tool by tool, with a separate object type for each. Overrides for `navigate` use `BrowserNavigateConfig`, and those for `new_tab` use `BrowserNewTabConfig`. For the pointer actions, `middle_click` has `BrowserMiddleClickConfig` and `mouse_move` has `BrowserMouseMoveConfig`. The reading tools follow the pattern as well: `read_console` pairs with `BrowserReadConsoleConfig`, and `read_network` pairs with `BrowserReadNetworkConfig`. Other tools in the toolset have config objects of their own.